Cowork usage tags, in beta for Claude Desktop on third-party clouds, give admins two optional controls over how tags are filled in on Cowork projects. An admin can set a list of values for people to pick from. An admin can also require a tag before someone creates a project. The tags themselves are labels, such as client, by which the organization breaks down its usage.